A translation agency's project managers scroll through agent sessions in a mobile app. The "back" arrow works only because the app stores every cursor that it has seen, and that stack disappears whenever the phone closes the app.

Since June 30, 2026, Claude Managed Agents has offered a simpler way. On that date, listing sessions gained backward pagination: `GET /v1/sessions` began returning a `prev_page` cursor alongside `next_page`. A cursor is a value from the response that marks a page of results. Passing the `prev_page` value as the `page` parameter returned the previous page of sessions.

```
GET /v1/sessions?page=<prev_page value>
```

The back arrow can read `prev_page` from the response that is currently on screen, and the stored stack of cursors can be deleted.